Clients send Rosa, a freelance developer, their specifications as PDF and Word files. Her workaround is to open each one, copy the text, and reformat it by hand as markdown before she starts coding with Claude Code.

A custom MCP server can take over that chore. MCP is the Model Context Protocol, and a server built on it can add entirely new capabilities to Claude Code. One example is a server with a document conversion tool, `document_path_to_markdown`, which lets Claude read PDF and Word documents and convert them to markdown format. Rosa would stop any running Claude Code session and register such a server with a name and its start command:

```bash
claude mcp add documents uv run main.py
```

After she restarts Claude Code, she asks Claude to convert a client's file to markdown, and Claude uses the tool automatically.